A page cursor saved from an earlier Claude Managed Agents memory listing cannot be reused after switching to `agent-memory-2026-07-22` if it was issued without that beta header. The fix is to drop the cursor and request page one of `GET /v1/memory_stores/{memory_store_id}/memories`. Staying on the older header does not preserve the older listing rules, because `managed-agents-2026-04-01` takes on the same memory list behavior on July 22, 2026.